**Automatic pauses from risk detection**

An automatic pause is one that risk detection sets on an agent on a self-hosted Claude Managed Agents server. Only an administrator can lift it. Lifting it isn't a lasting exemption, because the next check can pause the agent again. In the console on the server, the unpause action is labeled **Resume**.